An engineer at a logistics startup runs an agent that spends hours reconciling shipping manifests. A fast model sometimes picks a poor plan and follows it for many steps, while a stronger model costs too much for all that output. Her workaround is a script that stops the agent, sends its notes to the stronger model and pastes the advice back.

The advisor tool on the Claude API covers this pattern. It launched in beta on April 9, 2026, and it pairs two models. The executor is a faster model that generates the bulk of the tokens. The advisor is a higher-intelligence model that gives strategic guidance in the middle of generation. Long-horizon agentic workloads get close to the quality of the advisor working alone, while most token generation is charged at executor-model rates. To use the beta, she includes the beta header `advisor-tool-2026-03-01` in her requests.